Does the script handle the problem itself, or pass it on to Claude? Does it deal with errors explicitly and in a way that helps? Is it clearly documented? An author can put these three questions to each script bundled with an Agent Skill, such as `analyze_form.py` or `validate_form.py`. A script that defers to Claude, handles errors vaguely or lacks clear documentation needs more work before the Skill is shared. All three questions come from the "Code and scripts" group of the checklist for effective Skills.